The HR head of a charity with offices in several countries doubts that tools built by a US company reflect how nonprofits abroad work. She asks whether any nonprofit had a say in them.

Two testimonials on Anthropic's Claude for Nonprofits page describe such feedback. Best Friends said that being part of Anthropic's design partner circle let it help shape tools around real nonprofit challenges. Its representative was impressed by how quickly Anthropic incorporated feedback and translated it into practical improvements. A global organization said it tested every skill and gave candid feedback, "including that the first version assumed a small US charity." According to that organization, the next version handled a job posting for a role in Bogotá with Colombia's context in mind, and seeing its input reflected so quickly mattered to it.